**Q: I'm pretty new to Claude plugins and saw one called Explain by Scrimba. What does it actually do, and what kinds of things can I point it at?**

Explain by Scrimba is a plugin listed in the Claude marketplace. With it, you ask your agent to explain something, and the explanation comes back as an instant narrated slideshow. The listing says it can explain "anything" and gives these examples: a concept, a document, an architecture, a codebase, and a git branch or PR (pull request). So you might ask for an explanation of an idea you are studying, or of the changes in a pull request you are about to review.